# Briefing: measuring the Maintain stage of the AI-native SDLC

Anthropic's AI-native SDLC playbook (August 21, 2026) gives each play leading and lagging indicators. This briefing covers two plays from Stage 6: closing the loop, where a deterministic script invokes Claude after a metric breaches its control band, and recurring codebase scans, hosted as Claude Security.

**Closing the loop**

- *Leading:* the time between a band breach and an `intent.md` (Claude's diagnosis, written in the Stage 1: Plan format) appearing in the triage queue. It is set against the old time from incident to post-mortem action. The detection script's log holds the breach timestamp and tier.
- *Lagging:* the share of findings that turn into merged fixes, read by comparing the triage queue with PR history, and repeat incidents of the same class.

**Recurring scans**

- *Leading:* the share of connected repositories that have a schedule, and the time from a finding's report to its patch entering the PR review gate. Both come from scan history and PR metadata.
- *Lagging:* vulnerabilities caught by the scheduled scan compared with those discovered in production or reported externally, taken from the incident tracker, and the trend in findings per scan on repositories that have been through several runs.

**The role of evals**

In both plays a lagging figure is expected to decline partly because of evals. Repeat incidents should fall as fixes add cases to the eval suite, and findings per scan should fall as fixes and evals accumulate. For security work, the playbook advises adding an eval for the vulnerability class to the continuous eval suite once the fix is released to production.

**Where records live**

Claude Security findings can be exported as CSV or Markdown, or sent by webhook, so that the organization's existing tracker and audit systems stay the system of record.